**Q: I'm new to Zoom's granular OAuth scopes. Is there a pattern to the Contact Center ones, or do I have to memorize each string?**

There is a pattern. The Zoom plugin in Anthropic's knowledge-work-plugins GitHub repository (`partner-built/zoom-plugin`) includes a reference file, `skills/oauth/references/granular-scopes.md`, that maps Zoom API endpoints to their granular OAuth scopes. For the Contact Center groups Agent Statuses, Asset Library, Call Control, Campaigns, Dispositions, Engagements and Flows, every listed scope takes this shape:

```
contact_center:<action>:<resource>:admin
```

The action is one of read, write, update or delete, and the resource names the object involved. Getting a flow, for instance, needs `contact_center:read:flow:admin`. Resource names still have to be looked up, since some list endpoints use their own.